After enabling thinking in a chess coaching app, a developer sees bills and rate limit consumption rise even though the visible advice is as short as before.

Thinking is the reasoning Claude generates in a turn's output alongside its text response, and on the Claude API those tokens are counted in four places. They count toward the context window limit, together with all other input and output tokens. They are a subset of the `max_tokens` parameter, so thinking and the visible advice share that allowance. They are billed as output tokens. They also count toward rate limits. For the chess app, this means setting `max_tokens` high enough to cover both the reasoning and the answer, and including thinking tokens in cost and throughput estimates. The `usage` field in each response reports what the request consumed.